Protocol version, client info and client capabilities all appear in the example completion requests of the Model Context Protocol (MCP) 2026-07-28 schema. The key `"io.modelcontextprotocol/protocolVersion"` holds `"2026-07-28"`, the key `"io.modelcontextprotocol/clientInfo"` holds `{"name": "ExampleClient", "version": "1.0.0"}`, and the key `"io.modelcontextprotocol/clientCapabilities"` holds an empty object, `{}`. All three share the prefix `io.modelcontextprotocol/`, and they sit inside `_meta`, a required part of the params that a client sends with `completion/complete` when asking a server for completion options.